**Doesn't the safety blocklist keep an unrestricted sandbox in check?**

*I heard Anthropic blocks bad sites anyway, so I figured open networking on my Managed Agents cloud environment is already filtered down to approved destinations.*

That reads the blocklist backwards. When a Claude Managed Agents (beta) cloud environment uses `unrestricted` networking, sandbox code may send requests to every host on the internet apart from those named on a general safety blocklist. The list removes certain hosts. It does not work as an allowlist, which would name the only hosts permitted.

Every site missing from the blocklist stays reachable, and the blocklist places no limit on what the agent does once it gets there. To confine the agent to destinations you approve, use `limited` networking and name those hosts in `allowed_hosts`.